Typing `/` in Claude Code may show no skills from a plugin that another author published, even though the plugin loaded without any error. The plugin might simply ship no skills, and its list of contents will tell you. Run `/plugin` in the session, go to **Installed**, and open that plugin's details pane. An absence of skills in the details pane means there are none for the `/` menu to display.